Three numbers bound how many pictures Claude accepts at once: 20, 100 and 600. Twenty is the maximum for each message in the claude.ai chat interface. One hundred applies to each Claude API request when the chosen model has a 200k-token context window. Six hundred is the per-request API maximum for all models outside that group.